**Messages API rate limits apply to workflow run threads**

Messages API rate limits cover the model requests made by the threads of a workflow run in Claude Managed Agents (beta). A workflow run executes a program that an agent writes to run many agents. Each thread's requests count toward the organization's limits for the model that the thread uses, together with the organization's other traffic. Leave room for a run within those limits, or request higher limits.